**Field context endpoints in the Jira Cloud REST API**

`GET /rest/api/3/field/{fieldId}/context` lists a custom field's contexts, meaning which projects and issue types the field applies to. It also supplies the `contextId` needed by a second endpoint, `GET /rest/api/3/field/{fieldId}/context/{contextId}/option`, which returns the options of a select-list custom field. According to the jira-api skill's reference in Anthropic's claude-tag-plugins repository, those options are defined per context, so the calls run in this order:

```
GET /rest/api/3/field/{fieldId}/context
GET /rest/api/3/field/{fieldId}/context/{contextId}/option
```